**My regex for pulling the chosen shipping method out of Claude's reply broke again when the wording changed. Better regex, or stricter prompt?**

Neither addresses the cause. Writing a regex to extract a decision from model output is a clear sign that the decision should have been a tool call. Parsing free-form text to recover structured intent means the structure belongs in a schema.

Define a tool in the Claude API whose schema lists the fields you need, such as the shipping method. A tool schema enforces the shape of the output, so when Claude calls the tool, the response contains a `tool_use` block with the tool name and a JSON object of arguments. You read specific fields from that object instead of hunting for the information inside prose.